Checkly MCP, Checkly's official MCP (Model Context Protocol) server, comes with guidance on when to use it. Its Claude marketplace listing says: "Use it when your agent needs live Checkly account context, check status, check results, test sessions, root cause analyses, result assets, status pages, incidents, account environment variables, or to trigger existing checks." Most of the cases concern information from Checkly, and the last one is an action, limited in that wording to checks that already exist.